**My agent set `GOPRIVATE` in yesterday's session. Do I need it again today, and how do I name two hosts?**

Yes, run it again: in a `limited` Claude Managed Agents (beta) environment, every session gets a fresh sandbox, and the agent must run the command in each one before fetching the module. Separate hosts with commas. If you also set `GONOSUMDB`, it must list every `GOPRIVATE` host too:

```bash
go env -w GOPRIVATE=go.example.com,mods.example.com
go env -w GONOSUMDB=go.example.com,mods.example.com,cached.example.com
```

The `GOPRIVATE` hosts also belong in the environment's `allowed_hosts`. Both variables turn off checksum verification against `sum.golang.org` for those modules, so name only hosts you trust.